**Q: I thought `/brief` in Anthropic's Legal Productivity Plugin only produced a morning summary. True?**

No, the morning summary is one of three modes. The `/brief` command generates contextual briefings for legal work, and the word after it picks the type:

```
/brief daily          # Morning brief of legal-relevant items
/brief topic [query]  # Research brief on a specific legal question
/brief incident       # Rapid brief on a developing situation
```

Choose `daily` to start the day, `topic` followed by your query when you want research on one specific legal question, and `incident` when a situation is developing and you need a brief quickly. The plugin, built for in-house legal teams, does not provide legal advice, so licensed attorneys should review its analysis before anyone relies on it for legal decisions.